**Where's the Claude skills directory, and who's in it?**

It is available at claude.com/connectors. The skills directory, which Anthropic announced on December 18, 2025, is a collection of partner-built skills, meaning repeatable workflows for Claude that partner companies have created. The partners that Anthropic named were Notion, Canva, Figma and Atlassian, along with others, and it described the collection as growing. In the Claude apps, you browse the directory and then enable a skill in Settings > Capabilities > Skills.